**Q: Claude Desktop says "Quit and reopen Claude; if this comes back, ask your IT team to let Claude use the system OpenSSH client." So I need OpenSSH installed?**

That card doesn't ask for an install. It means the device couldn't start the OpenSSH client earlier in this run of the app, so Claude Desktop used its built-in SSH client for a host that needs OpenSSH. Restart the app, and involve IT if the card returns.

A different card covers installation: "Ask your IT team to install Microsoft OpenSSH 9.4 or newer, then quit and reopen Claude". That one appears when the app used the built-in client because it found no usable OpenSSH client. There, install version 9.4 or newer first, then restart.